Airbnb Search & Listings, the Desktop Extension in Claude's plugin marketplace that searches Airbnb listings and fetches property details, respects robots.txt by default. Its listing on claude.com also mentions an option to override that default, and the purpose it attaches to the override is testing. The exact wording is: "Respects robots.txt by default with option to override for testing purposes."